The dcf-model skill in Anthropic's financial-services repository tells Claude how to gather data at the start of a discounted cash flow (DCF) build. For market data, Claude checks available MCP servers, uses web search/fetch for stock prices, beta and other market metrics, and asks the user if specific data is needed. For historical financials, it checks MCP servers such as Daloopa, asks the user when the data is not available via MCP, and, as a fallback, extracts figures manually from 10-Ks in SEC EDGAR filings.